**Q: I run Claude Code with `-p`, and tool calls that normally prompt me are getting denied. Can a hook help?**

Yes. In a `-p` run with no permission host, outside `dontAsk` mode, a call that would prompt you is denied unless something approves it. A `PermissionRequest` hook is one thing that can give that approval.

`PermissionRequest` hooks fire when Claude Code is about to ask you for permission, so they cover the calls that would prompt you. Hooks in a settings file or a plugin's `hooks/hooks.json` still can't loosen restrictions past what permission rules allow, so an `"allow"` doesn't bypass deny rules from settings.